# Design note: where each fact lives in a Claude content moderation pipeline

The pipeline in the Claude Cookbook guide "Content policy enforcement with Claude" checks content with rules, and a rule can only test facts that are available to it. Those facts come from three places.

**The extraction schema.** The developer writes it. It is the contract between Claude and the rule engine, listing the complete set of facts that can be known about a piece of content. The ad-creative example has 17 fields. Some are objective, like the boolean `price_or_rate_shown`. Others are bounded judgments, like `text_coverage`, which takes `low`, `medium` or `high`. Choosing this mix is how the developer sets the amount of judgment the system allows.

**The context schema.** Some facts describe the placement and cannot be read from the creative: where the ad will run, on which channel, and whether the advertiser is managed or self-serve. The platform knows these before review begins, so they go in a second, smaller schema. In the ad example it has this shape:

```json
{
  "country": "string",
  "state": ["string", "null"],
  "channel": ["display", "social", "video", "email"],
  "advertiser_tier": ["managed", "self_serve"]
}
```

Application code supplies these values when it requests a verdict, and nothing is ever extracted for them. They allow a rule to be limited to a setting such as "only in New Jersey".

**LLM assertions.** A clause such as "no one who looks under 25" calls for a judgment. The pipeline handles it as an LLM assertion, meaning a field whose value the model judges. The rule engine, which calls no model, still makes the decision from the fields. The guide also demonstrates adding a rule from one plain-English sentence.